**Q: Where does the name of a beta feature go when I call Claude through an official client SDK? I have the string but no idea which argument wants it.**

It goes in the `betas` parameter. The SDK takes the names you supply and sends the `anthropic-beta` HTTP header for you, which is the header the Claude API uses to turn on experimental features. You don't have to build that header yourself.

Some languages name this differently. C# and Go call it `Betas`. Java uses the method `.addBeta()`, and Rust uses `.add_beta()`. In Python the argument looks like `betas=["context-management-2025-06-27"]`, passed to a call in the beta namespace such as `client.beta.messages.create(...)`. Use the exact name from the feature's documentation, and expect that a beta may change with notice or be removed.